# Decision guide: which Anthropic TypeScript SDK version does the job need?

Three releases of the Anthropic TypeScript SDK from December 2026 set the minimum version for the needs below. Find every need that applies, then take the highest version.

**Choose 1.16.0 (2026-12-01) or later if:**

- Claude Managed Agents will run on Amazon Bedrock, which this release began to support.
- The code handles the `storage_not_ready` error code.

**Choose 1.19.0 (2026-12-09) or later if:**

- The application uses async tools. The release introduced them with three pieces: the `wait_20261101` tool, a `status` field on tool results and `capabilities.async_tools`.
- Claude Managed Agents sessions or deployments use `async_tools`.
- Custom tools in Claude Managed Agents use `permission_policy`.
- An Admin API script works with Connectors, Connector Requests or Connector Request Blocks.
- The IP allowlist must be read or replaced from code.
- The code calls the endpoints for Claude Tag Bundle repositories or plugins.

**Choose 1.20.0 (2026-12-10) or later if:**

- Usage or cost reports are to be filtered or grouped by claude.ai Project.
- Those reports are to be filtered or grouped by Project tag, or Project tags are handled through the Admin API.
- The code reads `delivery_health.traces` on beta telemetry destinations.

**Two examples.** A team that runs Managed Agents on Amazon Bedrock and wants `async_tools` on its deployments needs 1.19.0, since 1.16.0 covered the platform only. An administrator who replaces the IP allowlist and also groups the cost report by Project tag needs 1.20.0, because the allowlist support arrived in 1.19.0 and the grouping one day later.